The owner of a small moving company misses calls while his crew is on the road, and he also wants someone to phone customers back. A colleague mentions a service that handles both directions, and he asks what it actually is.

The service is Vapi. The Vapi MCP listing in the Claude marketplace describes Vapi as a platform for building voice AI agents that make and answer phone calls. A voice AI agent, in this sense, speaks with people over the phone, both on calls it places and on calls it picks up. That description is the listing's own. The same listing offers Vapi MCP, a connector that lets Claude work in a user's Vapi account, so he could build such an agent by describing it to Claude.